The catch block never fires. In a PHP subtitle-review tool, a hook wrapped around Claude requests first pings the studio's own job server with a PSR-18 HTTP client (PSR-18 is the PHP standard for HTTP clients). When that ping fails, the developer expects the client's exception, yet the logs show a Claude connection error.

The Anthropic PHP SDK is behaving as designed. The hook is a middleware, code that runs around every HTTP request the client sends. When a middleware throws a PSR-18 `ClientExceptionInterface`, the SDK handles it as a connection error, and the calling code receives `Anthropic\Core\Exceptions\APIConnectionException` instead of the original.

The fix is to catch `APIConnectionException` around the SDK call. Its `getPrevious()` method returns the underlying exception, or `null` if there isn't one. Other middleware exceptions arrive unchanged, although `Anthropic\Core\Exceptions\RetryableException` first makes the SDK retry the attempt.